**A customer got charged wrongly and I'm new to support. How does the /draft-response skill in Anthropic's customer-support plugin lay out a billing reply?**

The billing or account template in `/draft-response` opens by recognizing that billing issues "need prompt attention." Next comes what you found in the account: a clear, factual explanation of what happened and the impact on the account, such as charges or access. After that it lists the actions you are taking to fix it, with a timeline.

The following line depends on the case. If the fix is immediate, you say it has been corrected and give the timeframe in which the change will show. When investigation is needed, you say you are escalating to the billing team and will have an update by a specific date.